Each morning a middle school counselor logs into several programs that do not talk to one another just to piece together one child's situation. He wonders whether anything could pull those scraps into a single record. Panorama, a K-12 education company profiled in an Anthropic case study, does this using Claude in Amazon Bedrock. It integrates data from multiple disconnected school systems into what it calls unified student profiles, so information about one student that was spread across separate systems is brought together. According to the case study, Panorama also delivers secure processing that protects sensitive student information. Integration and secure processing appear together among the results the case study credits to Panorama's use of Claude in Amazon Bedrock.